**Our ticketing MCP server still needs the credential we keep in a vault, but we'd also like it to know which agent is calling. Can self-hosted Claude Managed Agents do both in one request?**

It can. An entry with `auth` sends the agent identity token (a signed JWT naming the agent) instead of the vault credential. To send the two together, swap `auth` for `agent_token_header`:

```yaml
mcp_servers:
  - type: url
    name: tickets
    url: https://mcp-gateway.example.com/tickets
    agent_token_header:
      audience: https://mcp-gateway.example.com
```

Each value then gets its own header. `Authorization` carries the vault credential, exactly as it would for an entry that has neither field. `Agent-Identity-Token` carries the agent's token, and its value has no `Bearer` prefix, so the receiver should read the header value as the token itself.